Deletion of Claude Tag data starts right away when a deleting action is taken in Slack or in Claude admin settings, and it completes in the background. Afterward, copies can remain in routine backups for a limited period before they age out. That backup period applies to data deleted by one of those actions and to data deleted by the Enterprise plan's **Retention period for Claude Tag sessions** setting.